After a colleague edits their shared agent, Amara can never tell afterwards which prompt and model a test run used. She has been copying the configuration into a notes file before each run.

The response to Create Session in Claude Managed Agents (beta, `POST /v1/sessions`) contains that information. Even when the request passes only an ID string, such as `"agent": "agent_011CZkYpogX7uDKUyvBTophP"`, the returned session's `agent` field is the full definition: `id`, `name`, `description`, `version`, `model`, `system`, `tools`, `skills`, `mcp_servers`, `execution_identity` and `multiagent`. A partial view:

```json
{
  "agent": {
    "id": "agent_011CZkYpogX7uDKUyvBTophP",
    "name": "My First Agent",
    "model": {"id": "claude-opus-5-5"},
    "multiagent": null,
    "version": 1
  }
}
```

An ID string pins the agent's latest version for the session, so `agent.version` shows which one was selected. Amara now saves the `agent` object with each run.